Wen is writing a small helper for her platform team at a Claude Enterprise organization. She has the identifier of a role stored in a variable and is unsure where it goes in the request that looks the role up.

With the Get RBAC Role endpoint of the Claude API, the identifier goes into the URL path. The endpoint has one path parameter, `rbac_role_id`, which is a string containing the ID of the RBAC Role to fetch. It fills the placeholder in `GET /v1/organizations/rbac_roles/{rbac_role_id}`. For a role whose ID is `rbac_role_016J8xVtKpDq3Wy9ZmN2hR4s`, Wen's request line becomes:

```
GET /v1/organizations/rbac_roles/rbac_role_016J8xVtKpDq3Wy9ZmN2hR4s
```

Her helper therefore needs the role's ID as a string. The RBAC Roles API that this endpoint belongs to works for Claude Enterprise organizations only.